**My IDE wants to know where `UserListParams` comes from in Anthropic's Java SDK. And once it resolves, do I need a custom iterator to get beyond page one?**

Look under `com.anthropic.models.beta.organization.*`. That is where the Java SDK keeps the param builders for the Admin API, Anthropic's API for managing an organization, and `UserListParams.builder()` is one of them.

No custom iterator is required. Call `.autoPager()` on the list result, and an ordinary enhanced `for` loop visits the members on every page:

```java
var params = UserListParams.builder().limit(10).build();
for (var user : client.beta().organization().users().list(params).autoPager()) { /* ... */ }
```

Each step of the accessor is a method call with parentheses, as in `client.beta().organization().users()`.